**Why a cancelled MCP task can still show `working`**

A Model Context Protocol (MCP) client sends `tasks/cancel`, receives the server's acknowledgement, polls `tasks/get`, and sees the status `working`. This is permitted, and any other non-terminal status is permitted at that point too. Later the task might even report `completed` rather than `cancelled`, since work that ends before cancellation takes hold may settle in a different terminal status. The Tasks Extension (SEP-2663, created 2026-04-27) allows both outcomes because it defines cancellation processing as eventually consistent.